**Q: Route for fetching one Claude Tag Bundle?**

Use Get Bundle, which is part of the Claude API's beta organization API:

```
GET /v1/organizations/claude_tag/bundles/{bundle_id}
```

It retrieves a single Bundle, meaning one named set of access that Claude can use in a Slack channel or a Slack workspace. Put the Bundle's identifier, which begins with `capp_`, in place of `{bundle_id}`; the host is `https://api.anthropic.com`. The response is a `BetaClaudeTagBundle` object. Be aware that it leaves out what the Bundle grants: Plugins, repositories, credentials, and domains each come from a separate endpoint.